**Q: I'd like to log and lint after edits in Claude Code, but I'm tight on context. Will hooks make that worse?**

By default, no. Hooks are actions that Claude Code runs at lifecycle events, and they execute outside the main conversation, so nothing loads into context. Their cost is zero with one exception: when a hook returns output that gets added as messages to your conversation, that output takes up context.

This makes hooks ideal for side effects such as linting and logging that don't need to affect Claude's context. A logging hook that returns nothing is free. A lint hook that sends its errors back to Claude costs the context that those messages occupy.